Adding storage buckets and encryption keys, enabling the feature on a workspace, and then checking the result: these three stages make up the setup of Enterprise Frontier Safeguards, a beta feature, on Claude Platform on AWS. An administrator reaches the Claude Console through the AWS Console and does the setup there. Because certain decisions along the way are irreversible, the configuration should be planned before the first stage begins.